**Q: My Claude agent has a dozen tools. Do I need to add `cache_control` to every single one to get them cached?**

You need it on only one. With Claude prompt caching in the Messages API, a `cache_control` field on the last definition in the `tools` array caches all the tool definitions as a single prefix, including those listed before it. In this request fragment, the marker on `get_document` also covers `search_documents`:

```json
"tools": [
  {
    "name": "search_documents",
    "description": "Search through the knowledge base",
    "input_schema": {
      "type": "object",
      "properties": { "query": { "type": "string" } },
      "required": ["query"]
    }
  },
  {
    "name": "get_document",
    "description": "Retrieve a specific document by ID",
    "input_schema": {
      "type": "object",
      "properties": { "doc_id": { "type": "string" } },
      "required": ["doc_id"]
    },
    "cache_control": { "type": "ephemeral" }
  }
]
```